A legal secretary can edit some records in her firm's practice software and not others. She asks the office manager whether going through Claude would let her change a record that her own login won't let her touch.

It would not. With the 8am MyCase plugin, which connects Claude to 8am's legal practice management software MyCase, each person signs in with their own MyCase account. Every request then runs as that person, under their existing MyCase permissions. The plugin's listing states the result directly: "Claude can see and change only what your MyCase user can." So when the secretary asks Claude about a case, it reaches the same records that her MyCase user reaches, and a record she can't change in MyCase is one Claude can't change for her. Adding and updating records through Claude also requires the Advanced MyCase plan.